`.claude/commands/` holds Claude Code custom command files, which keep working now that custom commands have been merged into skills. A file directly in the folder takes its command name from the file name without the extension, so `.claude/commands/deploy.md` is `/deploy`. For a file in a subdirectory, the name starts with the subdirectory path relative to `commands/`, with each `/` replaced by `:`, followed by the file name. `.claude/commands/frontend/component.md` therefore becomes `/frontend:component`.